**I'm new to the Claude Compliance API and working my way through the part about roles. What are the response objects there called, and what do they hold?**

The Roles reference for the Claude Compliance API defines two response objects: `RoleRetrieveResponse` and `RoleListResponse`. They appear under the headings Role Retrieve Response and Role List Response. Both carry the same one-line description, "Role information for compliance responses." The description alone therefore doesn't tell them apart; the names differ in "Retrieve" versus "List". The same reference covers three GET endpoints under `/v1/compliance/organizations/{org_uuid}/roles`: List Compliance Roles, Get Compliance Role and List Compliance Role Permissions.